**The `upstreams` list in the Claude apps gateway**

`upstreams` is the required part of `gateway.yaml` that says where the Claude apps gateway sends inference, such as Anthropic, Amazon Bedrock, or Microsoft Foundry. It is an ordered list, so position matters. For each request, the gateway forwards to the first upstream that resolves the requested model. An upstream can carry a `groups` list, and the gateway passes over any entry whose `groups` list excludes the developer who made the request.